# Worked example: where do members use connectors?

An administrator of a Claude Enterprise organization wants to know which surfaces drive connector use. She holds an API key with the `read:analytics` scope and first tests it against the Claude API's Get Connector Usage endpoint, sending Bearer authentication and the version header:

```bash
curl https://api.anthropic.com/v1/organizations/analytics/connectors \
    -H 'anthropic-version: 2026-10-21' \
    -H "Authorization: Bearer $ANTHROPIC_API_KEY"
```

Next she adds `group_by[]=product`. One row has `product` set to `office_agent`, and she finds its per-surface detail in `office_metrics` (illustrative numbers):

```json
"office_metrics": {
  "excel": {"distinct_session_connector_used_count": 12},
  "outlook": {"distinct_session_connector_used_count": 4},
  "powerpoint": {"distinct_session_connector_used_count": 1},
  "word": {"distinct_session_connector_used_count": 3}
}
```

Excel leads, with 12 distinct Office Agent sessions that used the connector.

Some members had turned on Chat and Cowork unified, which places Cowork's features inside claude.ai chat. Connector use recorded under that mode is in `chat_cowork_unified_metrics`, split into `chat` for conversations and `sessions` for Cowork sessions. The object is omitted where the mode is not available. For Cowork work she reads `sessions.distinct_session_connector_used_count`, which measures the same thing as `cowork_metrics.distinct_session_connector_used_count` but for unified-mode activity. When she later queries a window with `starting_date` and `ending_date`, she labels that count approximate (typical error under 2%) and leaves a blank wherever an aggregated row returns null because no distinct count could be computed.

Finally she plans a matching chart from the organization analytics `/artifacts` endpoint. It needs four columns, `chat`, `claude_code`, `cowork` and `chat_cowork_unified`, because only those surfaces create artifacts. There is no `office_agent` column to fill.